**Q: After updating Claude Code, `tool_parameters` is missing from our OpenTelemetry tool_result events. I think it's now behind an environment variable. Am I right?**

You are. Since Claude Code 2.1.85, `tool_parameters` in OpenTelemetry tool_result events is gated behind this setting:

```
OTEL_LOG_TOOL_DETAILS=1
```

The parameters are included only when that variable is set to `1`. If you run 2.1.85 or later without it, the tool_result events leave out `tool_parameters`, which matches what you are seeing. Set the variable to include them.